**Verifying that `create-mcp-app` is installed**

The name `create-mcp-app` is what an AI coding agent should report once the MCP Apps skill is installed. The skill is a folder of instructions and resources for scaffolding MCP Apps, which are interactive UI applications for the Model Context Protocol (MCP). To confirm the installation, ask the agent:

```
What skills do you have access to?
```

The reply should show `create-mcp-app` as one of the available skills.